Picture an assistant turn containing a `thinking` block that was produced right after a one-turn reminder. On Claude models with preserved thinking, that block stays valid when the conversation ahead of it is resent unchanged. The reminder is part of that conversation even after a later user message has stopped its text from reaching the model. Resend it verbatim in the same position of `messages`. The reminder here is a turn-scoped system message (`clear_at: "next_user_message"`), a Claude Messages API beta that requires the `mid-conversation-system-clear-at-2026-08-21` header.